**I'm building a checklist for our planning meeting. What goes under "faster, but we pay for it"?**

*We run an agent on the Claude API, and I want the complete list of paid speed options.*

Eight latency levers (changes meant to shorten the wait) cost money in a Claude API application:

1. Fast mode
2. Pre-warming
3. A longer cache duration
4. Keep-alives
5. Hedged requests
6. Concurrent subagents
7. A larger model
8. A higher effort level

Next to each one, write today's cost per task and the amount the lever would add to it. Get the added amount from that lever's current documentation page, fetched when you prepare the list, instead of from memory.